**A warning when fetched content tries to hijack Claude**

Web pages, file contents, and tool outputs can all carry text that attempts to take over Claude's behavior. In Claude Code, such externally sourced content is examined by a probe that runs on the API side. A suspected injection leads to a warning being placed in Claude's context, and that happens ahead of the result reaching the user. Anthropic calls the feature prompt injection screening and lists it among the safety additions to auto mode, its classifier-based alternative to permission prompts.